**Plain text, one JSON response, or a live stream**

A script that calls Claude Code non-interactively can receive the answer in one of three shapes. Plain text is what arrives when nothing is specified, and its value is `text`. A structured response carrying the session ID and metadata, with Claude's answer under `result`, comes from `json`. Real-time streaming as newline-delimited JSON comes from `stream-json`. The choice is made by passing one of these values to `--output-format` on the `claude -p` command.

```bash
claude -p "What does the auth module do?" --output-format json
```